**I've got topic, difficulty, language and a pile of annotator notes for each eval case. Can I dump them all into `tags`?**

Split them between `tags` and `meta`. In `results.jsonl` as laid out by `/claude-api build-eval` for Claude apps, `tags` is ordered. The first entry, `tags[0]`, is the primary grouping key and becomes the section header in the eval table, so use the cut you care about most, such as topic, task type or difficulty bucket.

Later entries appear as chips (small labels) beside the prompt in both the eval and transcript views. They suit short labels that help someone read a score: difficulty, source, user segment, language. Provenance IDs and raw annotator notes go in `meta`, which is carried through but never rendered.

```json
{"tags": ["billing", "hard", "french"]}
```